**`user.tool_confirmation` approves the input and sets no order**

`user.tool_confirmation` with `"result": "allow"` covers the call's input and nothing beyond it in a Claude Managed Agents session with async tools. Files, the shell's working directory and shell variables fall outside the confirmation, and other calls can change them while the call waits. Ordering isn't promised either: an allowed call can start while an earlier call is still waiting. In Python, where `call` is the tool use event:

```python
client.beta.sessions.events.send(session.id, events=[
    {"type": "user.tool_confirmation", "tool_use_id": call.id, "result": "allow"}
])
```